**Setting `oversized_image` to `"error"`**

The `oversized_image` option lives under `transformations` on an image block in a Claude API request. With the value `"error"`, it replaces the default silent downscale with a failure: any image that exceeds the called model's long-edge or visual-token limit gets a 400 response, and the error message states the size that would fit.

```json
"transformations": {"oversized_image": "error"}
```

An image already within the limits has nothing to resize and is not affected. The option suits code that treats Claude's returned pixel coordinates as positions on the exact image it uploaded.